**The 30-second limit on pauses and held keys in browser use**

Thirty seconds is the longest `duration` that a pause or a held key takes in the Claude API's browser use toolset (`browser_toolset_20260801`), and zero is the shortest. Keeping a key or chord pressed for that time is done by `hold_key`, which names the keys in `text`. Pausing with no key involved is done by `wait`, whose only required input is the number of seconds. Validating the 0 to 30 bound falls to your application, which executes these calls. A three-second pause has this `wait` input:

```json
{ "duration": 3 }
```